**Building a supervisor for capped sessions**

A supervisor process that decides whether a paused agent deserves more money needs two things: a signal that a spend cap was hit, and the identity of the affected session. Claude Managed Agents, in beta under `managed-agents-2026-04-01`, supplies both through a single notification, sent one time as the session reaches its cap and carrying a payload that names the session. That notification is the `session.budget_reached` webhook. On receiving it, the supervisor either lifts `max_list_cost` above the consumed list cost or leaves the session idle.